`caSecret`, `serverCertSecret`, `--ca-dir` and `--register-ca` are the settings that reveal which certificate authority (CA) replacement procedure a Claude Enterprise MCP tunnel needs.

| Setting found | What was supplied | What you replace |
| --- | --- | --- |
| Neither Helm value, or `--register-ca` on the Docker Compose `setup` service | No certificate | The CA that setup created |
| `caSecret` (Helm) or `--ca-dir` (Compose) | A CA and its key | Your own CA |
| `serverCertSecret` (Helm) or no flag (Compose) | A server certificate | That certificate's CA |

Installs made with `kubectl apply` or Kustomize all fall under the last row and use the Helm steps.